To permit a domain and everything beneath it in a Claude Managed Agents environment with `limited` networking, one entry is never enough. A plain hostname matches exactly one host, so `example.com` misses `www.example.com`. An entry with a leading `*.` matches all subdomains yet skips the domain itself. Both forms are written side by side in the host list, `allowed_hosts`:

```json
{
  "networking": {
    "type": "limited",
    "allowed_hosts": ["example.com", "*.example.com"]
  }
}
```